**Which well-known address an MCP client tries first**

An MCP client that must find protected resource metadata without help from a `resource_metadata` header value begins with the address that includes the path of the MCP endpoint. The Model Context Protocol (MCP) specification, version 2026-07-28, places that path after the well-known prefix, so an endpoint at `/mcp` leads to `GET /.well-known/oauth-protected-resource/mcp`. This first attempt is the sub-path probe, and it comes before the root address. For an MCP server hosted at the root, the step does not apply.